Priya, a finance analyst, pastes cost-centre names from a spreadsheet into a script that labels her company's projects. Most go through, but one is refused with HTTP status 400.

The Claude API's beta Organization API answered with `invalid_tag_value`, the code it returns when a tag value breaks its format rules. A valid value is a string that:

- is 1 to 256 characters long;
- has no leading or trailing whitespace;
- does not start with the `anthropic:` prefix, in any letter case;
- contains no control, line-break, invisible or blank-looking characters.

Her rejected cell turns out to end with a space, so she trims every value before sending it. When she later needs to clear a label, an empty string would fall short of the one-character minimum. A project's tags also take `null`, which removes a key's value, so she sends that.